**Couldn’t read that file. Choose a different zip.** is an import error in Claude Desktop on third-party (3P). On Windows, when the export file was chosen from a network path such as `\\server\share`, the user copies it to a local folder on the new device, or selects it through a mapped network drive such as `Z:\`. In any other case, the user copies the file from the old device again or makes a new export.